**So the Zoho Analytics MCP Server is basically middleware between an agent and Zoho Analytics?**

That's correct. The listing for the Zoho Analytics plugin in the Claude marketplace calls the Zoho Analytics MCP Server (Beta) a "middleware solution", meaning software that sits between two other systems and connects them. Here the two sides are AI agents and Zoho Analytics, and the server bridges the connection between them.

According to the listing, the server provides data analysis capabilities through a unified interface. The MCP in its name stands for Model Context Protocol, the standardized interface it implements, which enables AI models to interact with applications. Note that the server carries a Beta label.